**The four fields of a `str_replace` call**

A `str_replace` call from Claude's text editor tool (`str_replace_based_edit_tool`, Claude Messages API) swaps one specific string in a file for another. `command` must be `str_replace`, and `path` is the file to modify. `old_str` is the text being replaced, and `new_str` is what takes its place.

```json
{
  "command": "str_replace",
  "path": "primes.py",
  "old_str": "    limit = 100",
  "new_str": "    limit = 200"
}
```

The match on `old_str` has to be exact, whitespace and indentation included. The command is meant for precise edits.